An administrator planning connectors for Claude Desktop on 3P might look for a GitHub server, a web search server, or a Microsoft 365 server to deploy. All three already come packaged inside the app. Because they ship with Claude Desktop on 3P itself, these three servers are known as built-in connectors.